A support request may be what it takes to fix a wrong answer about a cloud account once the answer has been given. An applicant who links, say, an AWS account that uses Claude should know beforehand what that account is for. The prompt appears in Anthropic's Verification Portal during an Enterprise Frontier Safeguards (EFS, in beta) application, where linking a cloud account can bring up the question of whether it's for internal use or customer use.